Sailors message a marina's assistant asking whether to head out, and the developer wants a live weather lookup behind each answer. The model is Claude Opus 5.6, which can't be forced to call a tool: the `tool_choice` types `any` and `tool` return a 400 error.

Three steps take the place of forcing. The request sets `tool_choice` to `auto`. It uses strict tool use, meaning `strict: true` on a custom tool whose `input_schema` fits the JSON Schema limitations, or it uses structured outputs. And the prompt states when the tool applies, with wording such as "Use the get_weather tool."

None of this guarantees the call. Claude Opus 5.6 might answer without the tool, so the marina's backend needs a branch for responses that have no `tool_use` block instead of assuming that one is always present.